**Is Freshfields simply a Claude customer, or is there more to the relationship with Anthropic?**

There is more, by Freshfields' account. In a statement on Anthropic's Claude for legal teams page, the firm said that Claude's capabilities "have become an essential part of our proprietary AI-powered solutions," and that the approach in the Freshfields Lab has always been to build on the best available technology. It also said that it is co-developing agentic workflows with Anthropic that can handle multi-step legal tasks end-to-end. Freshfields said that for its clients this translates into faster, more precise and more scalable legal services.